Priya maintains a dashboard of every plugin at a logistics company and labels each `warn` result "minor finding". A colleague notices that one of those versions originally failed its check.

The label assumes too much. In Claude Enterprise, content scanning checks stored plugin versions, and the Plugins API reports the result in each version's `content_scan`. Organization owners, and members whose custom role can manage **Libraries**, can allow a failed version in claude.ai, and the API can then report it as `completed` with `warn`. Nothing in the response marks that an override happened. A `warn` assessment therefore has two possible meanings: a warning, or a failed scan that someone allowed.

Watching for changes is not a complete workaround. If a version's scan already reads `warn`, allowing it leaves `content_scan` unchanged. Priya's label should cover both cases, for example "warning or allowed failure".